Rosa signed out of Claude Code on an old laptop before returning it. The next day, on her desktop computer, the issue tracker that she connects through an MCP server asked her to log in again, though she had touched nothing on that machine.

The two events may well be linked. Claude Code 2.1.347 (December 14, 2026) changed `/logout` and `claude auth logout` to ask MCP servers, the outside tools connected over the MCP standard, to revoke recently used logins where possible. Some servers also sign you out on your other computers, which matches what Rosa saw.

Revocation does not always succeed, so the same release added a warning to both commands that names the MCP server logins that could not be revoked. Reading that warning at sign-out tells Rosa exactly which logins were not revoked.